Approving one sensitive action in the moment, while leaving an agent's standing scope no wider than before, is a capability Anthropic said it intended to give users of Claude Tag, where Claude acts in shared Slack channels through accounts of its own. The article "Agent identity in Claude Tag: a new access model for autonomous, team-wide AI" listed this among future plans for strengthening Claude Tag's security offerings and called it just-in-time credential grants.